# Reading a delete log from the Compliance API, line by line

Below is a log from a script that deletes projects and files in the new projects experience through the Compliance API. Each line gives the status, the value of `error.details.error_code` and the `x-should-retry` response header.

```text
1 DELETE /v1/compliance/apps/projects/{project_id}           503 deletion_not_run                    x-should-retry: true
2 DELETE /v1/compliance/apps/chats/files/{claude_file_id}    503 deletion_not_run                    x-should-retry: false
3 DELETE /v1/compliance/apps/projects/{project_id}           503 organization_data_location_unknown  x-should-retry: false
```

**Line 1.** The code `deletion_not_run` arrives with type `overloaded_error` and the message "The delete was not run, and nothing was deleted." It is returned when a project delete in the new projects experience, or a delete of one of that project's files, could not run. Because the header is `true`, the script retries with exponential backoff. It should allow for several attempts, since the condition can last for a while.

**Line 2.** The code matches line 1, but the header is `false`. Any retry would return an identical response, so the script stops.

**Line 3.** This body reads "Anthropic cannot establish where an organization's data is stored, so nothing was deleted." With `organization_data_location_unknown` the header is `false` every time, and the request is never retried.

**What the log cannot show.** "Nothing was deleted" describes only the request on that line. A previous call for the same project might have removed some of its sessions, or the project itself. For lines 1 and 3, check whether the project is already gone before recording it as intact. Where content still has to be deleted, send the `request-id` response header to your Anthropic representative.